No test set exists for a poetry-feedback app, and its owner has declined to pay for trial runs this quarter. The contractor still sees two ways to lower the Claude API bill: trimming input tokens and dropping a model tier.

Both go into the cost-optimization report as proposals. A lever stays unapplied in two cases: its measurement runs were not approved, or it is a tradeoff lever, one that exchanges cost for intelligence, that still lacks an eval. The input trim falls under the first case and is tagged *proposed*. The model change falls under both and is tagged *needs an eval*.

A proposal is more than a name on a list. Each one states its expected savings and its published quality cost, which lets the owner weigh it later. Those published expectations are directional, not guarantees.